**What would Claude Cowork hand back if finance gave it close files, or sales gave it a pile of call notes?**

Anthropic presents both as Claude Cowork use cases. For recurring close work, you point Claude at a folder of regional exports and budget files, and it returns a working spreadsheet with the variances flagged, along with a note on what didn't reconcile. For a sales read-back, you point it at a quarter of call notes. The result is a memo covering where every open deal stands, what the customer said was blocking it, and which objections keep coming up. Each of those points is quoted from the call note it came from.